`unsupported_content_type` reports that the Claude API's web fetch tool fetched something in a format it doesn't support. It is not a dependable filter. Text, HTML, and PDF are supported, but more types can join that set without notice, so a format that triggers this error now may stop doing so. Don't design an application around this code as the way to keep other content types out.